A developer who maintains a document-processing service has two sets of response parsers for uploaded files, one for the beta calls and one for the regular calls. After upgrading the Anthropic TypeScript SDK, she wonders whether both are still needed.

Version 0.122.0 (2026-08-27) aligned the two. From that release, the beta Files and Skills namespaces, `client.beta.files` and `client.beta.skills`, stopped sending the dated beta headers `files-api-2025-04-14` and `skills-2025-10-02`. They began returning the same shapes as the generally available `client.files` and `client.skills`, with type names that carry a `Beta` prefix. Her SDK calls can therefore share one parser.

One exception applies. A request made over raw HTTP that still sends either header keeps receiving the older beta shape, so any hand-written HTTP script of hers that sets those headers still needs the old parsing.